**Help desk reply: "Which token does my cURL request need?"**

*The request:* "I'm creating a Claude Managed Agents session by hand with cURL, for a self-hosted environment, with an S3 path in `metadata`. My request reads `ANTHROPIC_AUTH_TOKEN`, and I have nothing to put in it. Can I get a token and add it to my shell profile?"

*The reply:*

Managed Agents is in beta on the Claude API (header `managed-agents-2026-04-01`), and an access token for your request comes from Workload Identity Federation, which lets a workload obtain API access using its own identity token. There are two stages.

1. Set up federation with the `workspace:developer` scope. That is the default scope, and it is the right one for this request.
2. Exchange your workload's identity token for an access token, and put the result in `ANTHROPIC_AUTH_TOKEN` so that cURL can read it.

Please don't add the variable to your shell profile. `ANTHROPIC_AUTH_TOKEN` takes precedence over federation settings in every place where it is set. A profile entry would define it in each shell that loads the profile, and it would override your federation settings in all of them. Set it only in the shell where you run the cURL request.

You also aren't required to use federation for this. The Claude API accepts other credentials, and an API key is one of them, so a session for a self-hosted sandbox can be created with a key you already have.